Hundreds of base64-encoded pictures make a heavy Claude API request body. The body stays light if each picture is uploaded beforehand and the message carries only an identifier, in a source shaped like `{"type": "file", "file_id": file_upload.id}` in Python, where `file_upload` is the result of `client.files.upload`. Downsample or otherwise shrink the pictures before uploading them, since a request full of large images can fail short of the 600-image maximum even when they are referenced by ID. This is the Files API approach; Amazon Bedrock and Claude Models on Google Cloud (Google managed) take base64 sources only.